**Finding every assertion available to a Claude Code mod test**

Someone writing a TypeScript test for a Claude Code mod may know `toBe`, `toEqual` and `toHaveLength` but want to see what else can follow `expect(...)`. The test kit in `claude-code/testing` gives `expect` its own assertion set, so the place to look is the types that match your build. Open `claude-code/index.d.ts` among those types and run a search for `type Matchers` to get the complete list.